Testing a first guess against a metric is the opening step of an invented continuous integration (CI) investigation in Anthropic's On-Call Kit repository, anthropics/oncall-kit. A flat `runner.available` rules out runner capacity. The query `sum(ci.test.failures) by (pipeline)` compares six hours of failures per pipeline with the day before. The responder then checks releases and the last two hours of merges to `ci/` paths, and reads one complete failure log instead of only its summary. After the root cause is named and the change reverted, the incident is resolved once metrics return to baseline. The thread is the fictional test fixture INC-2001.